**Finding Anthropic's trust and safety information**

A university librarian is building a reading list on the AI tools that researchers on campus have used. For the entry on Anthropic's desktop research app, she has collected only news clippings and blog posts, and she wants to link to what the company itself publishes about trust and safety.

The legal information for the Claude Science desktop app points to two places for this. One is the Anthropic Trust Center at https://trust.anthropic.com. The other is the Transparency Hub at https://www.anthropic.com/transparency. She can add both links to her list.

Her entry should note that the desktop app has closed and that Claude Science is now in Claude. Access to the standalone app ended on December 16, 2026, with Enterprise access ending on January 8, 2027.